**Q: I'm new to the Anthropic Terraform provider. What can I configure about the traces that get sent to my collector?**

A: Those settings live in the `traces` block of `anthropic_beta_telemetry_destination`, the resource for an OpenTelemetry destination. The block has four arguments, all optional:

- `content_mode` (String) sets what the exported spans contain.
- `enabled` (Boolean) sets whether the destination receives traces.
- `endpoint_url` (String) is the full URL of a traces endpoint on a path other than `/v1/traces`.
- `max_content_bytes` (Number) is the most bytes of content that one exported span can contain.

If you leave out the whole `traces` block, every setting takes its default.